**How many students have Rising Academies' Claude-based tools reached, and in which countries?**

Over 150,000 students across Sub-Saharan Africa, as of Anthropic's customer case study on Rising Academies. The case study says a large number of students were using Rori, the organization's virtual math tutor built with Claude, in five countries: Ghana, Sierra Leone, Nigeria, Kenya and Rwanda. Students weren't the only users. The same case study reports that Rising Academies' tools, which include the teacher support system Tari, gave teachers 24/7 access to curriculum support and subject matter expertise.